Computer use in Cowork on macOS was restricted in two Claude Desktop releases of October 2026. In v2.26454.0 (2026-10-06), it stopped editing or saving hidden files and folders in the home folder, such as `~/.vimrc` or `~/.aws`. In v2.31226.0 (2026-10-08), it no longer saved into hidden folders, no longer typed into an app that was not responding, and no longer reported text as typed when nothing was.